**Q: As an admin, can I count on the local `audit.jsonl` files as our long-term record of what users did in Claude Desktop on 3P?**

No, because the file lasts only as long as its session. Claude Desktop on third-party (3P) deletes a session's `audit.jsonl` audit log together with the session. By default, a session stays until the user deletes it, so a user who removes a session removes its log as well. The app also doesn't send the file off the device.

To retain an audit trail, use the OpenTelemetry export to your own collector. That export goes to your collector, not to Anthropic.